The final message from `client.messages.stream()`, the streaming helper in the Claude API Python SDK, comes already assembled. As events arrive, the SDK builds up the text, the tool inputs and the usage, and `stream.get_final_message()` returns the result. Developers should read those values from that message and should not collect them from the events themselves.

```python
with client.messages.stream(
    model="claude-opus-5-6",
    max_tokens=64000,
    messages=[{"role": "user", "content": "Explain tides"}]
) as stream:
    for text in stream.text_stream:
        print(text, end="", flush=True)
    response = stream.get_final_message()

print(response.content)
print(response.usage.output_tokens)
```